**Which characters and lengths a Claude API tool identifier allows**

At least 1 and at most 128 characters, drawn only from letters, digits, underscores and hyphens: that is the rule for what you call a client tool (one your own code executes) in a Claude Messages API request. A space or a period falls outside the allowed set, so `get weather` and `weather.get` don't fit, while `get-weather` does. The rule is the regex `^[a-zA-Z0-9_-]{1,128}$`, and it applies to the `name` field of each definition in `tools`.